A product owner at an online bookshop notices that the site's shared help sessions have a start button but nothing a shopper can press once the problem is solved. She asks her developer what it takes to add a "Finish" control. The Cobrowse SDK API reference in the partner-built Zoom plugin for Claude gives the method: `endSession()` ends the current cobrowse session.

```javascript
await cobrowse.endSession();
```

The call is shown with `await` and with no arguments, made on the `cobrowse` object that `new ZoomCobrowse(config)` created. It acts on the current session, so the developer passes in no session ID. Ending is a different action in the Zoom Cobrowse SDK from `pause()`, which pauses screen sharing and has `resume()` as its counterpart.